A 400 error from Claude structured outputs that names `nullable` points to a schema like this one:

```json
{ "type": "string", "nullable": true }
```

The keyword belongs to OpenAPI and isn't part of JSON Schema, and the API rejects most keywords of that kind, a custom `x-order` included. To find where one came from, look at `json_schema_extra` in Pydantic, `.meta()` in Zod, `.configure()` in ArkType, or any MCP server schema passed along as a strict tool. Certain schema rules are different on Claude 5.5 and earlier models.